**Shipping a Rust MCP server to users without Rust**

When the people who will run a Rust MCP server should not need the Rust toolchain, distributing source through crates.io is the wrong fit, because `cargo install` depends on `rustup`. A prebuilt binary attached to a GitHub or GitLab release removes that requirement. The MCP Registry, currently in preview, lists such binaries under the MCPB package type, set with `"registryType": "mcpb"` in `server.json`, and that is the choice over Cargo for toolchain-free installs.